Dev's first automated review prompt was one line asking Claude to look at the pull request. He is a freelance web developer and wants guidance on writing something better for Claude Code Action.

The solutions guide in `anthropics/claude-code-action` lists five best practices: be specific in prompts, include the expected output format, set clear success criteria, provide context about the repository, and use inline comments for code-specific feedback.

The guide's security review example shows several of them together. It names the checks to perform and states how findings should be rated:

```yaml
prompt: |
  REPO: ${{ github.repository }}
  PR NUMBER: ${{ github.event.pull_request.number }}

  Rate severity as: CRITICAL, HIGH, MEDIUM, LOW, or NONE.
  Post detailed findings with recommendations.
```

For remarks about particular lines of code, Dev allows the `mcp__github_inline_comment__create_inline_comment` tool.